An inventory-software team reaches Claude through Microsoft Foundry. A developer exports `ANTHROPIC_FOUNDRY_RESOURCE`, runs a command with the Anthropic CLI, and finds that the request isn't going through Foundry.

That variable alone does not make `ant` select Microsoft Foundry. Selection needs `ant` 2.6.0 or later and one of these three:

- the `ANTHROPIC_FOUNDRY_API_KEY` environment variable
- the `ANTHROPIC_FOUNDRY_AUTH_TOKEN` environment variable
- the `--foundry-resource` flag

The near match in names is the trap: the `--foundry-resource` flag selects Foundry, while the similarly named variable set by itself has no such effect.

After setting one of the three, the developer should check for higher-priority credentials. `ant` takes the first match, and sources such as `ANTHROPIC_API_KEY`, `ANTHROPIC_AUTH_TOKEN`, a named profile and the Claude Platform on AWS settings all come before the Foundry step.